**We have a long, fixed set of instructions and a user question that changes with every call. I'd like to tag the instructions for caching myself. What does that request look like in TypeScript?**

Use manual cache control on the system prompt. With the Claude API TypeScript SDK, pass `system` as an array of text blocks, then add `cache_control: { type: "ephemeral" }` to the block that holds your instructions. The array form gives the marker a content block to attach to.

```typescript
const response = await client.messages.create({
  model: "claude-opus-5-6",
  max_tokens: 16000,
  system: [
    {
      type: "text",
      text: "You are an expert on this large document...",
      cache_control: { type: "ephemeral" },
    },
  ],
  messages: [{ role: "user", content: "What does the conclusion say?" }],
});
```

Keep that text byte-for-byte the same between calls, since caching is a prefix match. The entry's default time-to-live is 5 minutes.